`grow`, promote, shrink and `make check` each prove policy in openshell-policy, a Claude Managed Agents reference on NVIDIA OpenShell, against base plus the signed ceiling. `grow` proves the gateway's candidate effective policy, rejecting a proposal that exceeds it and leaving an unproven one for a person. Promote proves each new grant alone with base and current grants, skipping a failure, then all new grants together, writing nothing on failure. Shrink proves base plus new grants first against base plus old grants, then the ceiling, also writing nothing on failure. `make check` or CI proves base plus current grants and exits non-zero on failure.